Marcus runs the knowledge base for a support team and wants one dependable command that rewrites any stored article as Markdown, given only its id. His documents already sit behind a Python MCP server.

An MCP prompt fits: it is a pre-built instruction that the server hands to clients as messages. The pattern combines a decorator, a described argument, an f-string and a returned list:

```python
from mcp.server.fastmcp.prompts import base

@mcp.prompt(
    name="format",
    description="Rewrites the contents of the document in Markdown format."
)
def format_document(
    doc_id: str = Field(description="Id of the document to format")
) -> list[base.Message]:
    prompt = f"""
Your goal is to reformat a document to be written with markdown syntax.

The id of the document you need to reformat is:

{doc_id}
"""
    return [base.UserMessage(prompt)]
```

A client requests "format" with an article's id and receives one user message ready for Claude.